Bash tools, file tools, and custom tools served by your worker all run inside your network under a Claude Managed Agents (beta) self-hosted sandbox, so they can reach internal services that aren't publicly routable. MCP servers are the exception: Anthropic connects to them, and the worker does not. A private MCP server is reachable through an MCP tunnel, which works with a cloud environment or a self-hosted sandbox. Tunnels are in research preview, need an access request, and are available only on the Claude API.